Every so often, the log of a crossword-construction tool shows a 400 reading "cannot delete/archive while running", and rerunning the same job usually passes. The tool uses Claude Managed Agents through the TypeScript SDK, and its cleanup looks like this:

```ts
for await (const event of stream) {
  if (event.type === 'session.status_idle' && event.stop_reason.type !== 'requires_action') break
}
await client.beta.sessions.archive(session.id) // intermittent 400
```

This is a timing race. The session's SSE (server-sent events) stream emits `session.status_idle` slightly before the session's queryable status reflects it. An archive sent in that gap is refused because the session still counts as running, and `sessions.delete()` fails the same way.

The fix is to poll `client.beta.sessions.retrieve(session.id)` after the loop and to archive or delete only once `status` is no longer `running`. An open workflow run is a separate cause of 400s and must end first.